The LFA MCP Server is the single connector behind the LSEG Financial Analytics Plugin, a partner-built plugin in Anthropic's `anthropics/financial-services` GitHub repository. It supplies financial analytics tools from LSEG (London Stock Exchange Group) over MCP, the Model Context Protocol. Every tool that the plugin uses is served by this one server, so no additional connectors are needed.